**Q: I've been assuming that the limits in my tool's input schema are only documentation, so I re-check the latitude range inside the handler. Is that needed in a TypeScript MCP server?**

Those limits are enforced. With the TypeScript MCP (Model Context Protocol) SDK, constraints written in a tool's `inputSchema` do two jobs. They become part of the schema that clients see, and the SDK rejects a call that breaks them before the tool's code runs. Take this schema:

```typescript
inputSchema: z.object({
  latitude: z.number().min(-90).max(90).describe("Latitude of the location"),
  longitude: z.number().min(-180).max(180).describe("Longitude of the location"),
}),
```

A call with a latitude of -95 breaks `.min(-90)`, and one with a longitude of 200 breaks `.max(180)`. Neither call reaches the handler.